The allowlist setting `web_tools.allowed_domains` restricts every agent on a self-hosted Claude Managed Agents server to the domains you list, along with their subdomains. Its reach stops short of search queries. Whatever the list contains, each query that an agent makes with `web_search` still goes to the search service used by the inference provider. Adding the setting also turns on web tools once the change is applied.